A marketer at a meal-kit startup has to brief her team on rival services and would like the findings somewhere everyone can see and discuss them, not buried in a chat log. The Miro connector for Claude covers this with what its listing calls bringing research onto the canvas. Claude can research a topic, with competitors, user feedback, market trends and prior art given as examples, and then lay the findings out on a fresh Miro board. The results can take the form of diagrams, sticky notes, tables, docs and images, and the board is ready to share with a team. She asks Claude to research the competing meal-kit services and put the results on a new Miro board, then sends that board to her colleagues.